**How many turns does each agent get in the Python orchestration mode example?**

In a normal run of Anthropic's Claude API example, the main loop gets up to 30 turns and each subagent gets up to 15. An environment variable changes that:

```python
DOC_TEST_MODE = bool(os.environ.get("DOC_TEST_MODE"))
MAX_TOTAL_SUBTASKS = 2 if DOC_TEST_MODE else 200
MAX_SUBAGENT_TURNS = 1 if DOC_TEST_MODE else 15
MAX_MAIN_TURNS = 1 if DOC_TEST_MODE else 30
```

With `DOC_TEST_MODE` set, both turn limits fall to 1, and the number of subtasks the model may queue in one Workflow call falls to 2. The variable exists so the automated docs harness can confirm that the file compiles and finishes quickly without running the full orchestration. Keep it unset when you run the example yourself.